**`CLAUDE_CODE_DISABLE_NONESSENTIAL_TRAFFIC` and other Code tab exclusions**

`CLAUDE_CODE_DISABLE_NONESSENTIAL_TRAFFIC`, while set, prevents a Claude Code dynamic workflow run in the Desktop Code tab from pausing at a claude.ai usage limit. A dynamic workflow is a script that orchestrates many subagents. The Code tab also doesn't pause a run in an SSH, WSL, or scheduled task session, or in a session started from Remote Control or through a corporate launcher. In each of these cases, the agent that hit the limit fails instead of waiting for the reset.